The level at which Claude Desktop exports desktop telemetry can be `debug`, `info`, `warn`, `error` or `off`, and an administrator picks exactly one. In JSON configuration, whether stored locally or delivered by bootstrap, the choice goes in the `otlp` object, as in this example with `warn`:

```json
{
  "otlp": {
    "desktopLogLevel": "warn"
  }
}
```

For plist or registry deployment, the MDM key that holds the level is `otlpDesktopLogLevel`. It was new in v1.9255.0, released on 2026-05-26.